**Speeding up a Claude agent without losing track of quality or cost**

Several techniques that make a Claude API agent faster give up capability or raise cost, and a timing measurement alone will not reveal that. Four numbers give the fuller picture: accuracy, cost per task, time to first token (TTFT, the wait for any response) and time to last token (TTLT, the wait for the whole response). The Claude Cookbook notebook "Latency Optimization on the Claude API" tracks those four in an eval and advises having a robust eval in place before optimizing begins.